Which credentials sign a Zoom RTMS WebSocket handshake depends on the kind of Zoom app. A developer with a Video SDK App uses its SDK Key and SDK Secret, while a developer with a General App uses its OAuth Client ID and OAuth Client Secret. In the signature code of the partner-built Zoom plugin (anthropics/knowledge-work-plugins), the SDK Key or OAuth Client ID goes into the variable `clientId`, and the SDK Secret or OAuth Client Secret goes into `clientSecret`.

```javascript
const message = `${clientId},${idValue},${streamId}`;
const signature = crypto.createHmac('sha256', clientSecret)
  .update(message)
  .digest('hex');
```